An office administrator at a charity in Scotland has a subpoena on her desk, no lawyer yet, and no idea what to say when she finds one.

When a non-lawyer has not reviewed the subpoena with an attorney, the subpoena-triage skill in Anthropic's claude-for-legal litigation-legal plugin tells Claude to generate a one-page brief to bring along. It covers the subpoena type, issuing authority, deadlines, scope of what is sought, the objections framework and its strength, privilege and burden issues, a proposed response posture, what could go wrong, and what to ask the attorney. For finding a lawyer, the skill calls a professional regulator's referral service the fastest starting point: the state bar in the US, the SRA or Bar Standards Board in England & Wales, the Law Society in Scotland, Northern Ireland, Ireland, Canada or Australia, or the local equivalent. For her, that is the Law Society.